The `cma-sandboxes` Helm chart launches self-hosted Claude Managed Agents (beta) workers with an idle limit of 30 minutes, adjustable through its `sandbox.idleTimeout` setting. The idle limit is how long a worker waits on an idle session before finishing with it. Workers started outside the chart are far less patient by default, at 60 seconds. That shorter default applies to the `ant` CLI worker, changed with `--max-idle`, and to the SDK's `EnvironmentWorker`, changed with `max_idle` (TypeScript: `maxIdleMs`; Go: `MaxIdle`).